**Q: Can Factory's Code Droid go from a Jira ticket to a pull request?**

Yes, according to Anthropic's case study on Factory. The Code Droid is one of Factory's Droids, the company's name for its AI-powered systems that automate software development work, and Claude helps power it. It can take a ticket from a project management system such as Jira or Linear, work on the task, and then create a pull request that implements the requested feature or fix. Factory offers it alongside the Review Droid, a separate product that automates code review.